**Estimating the operating work for each Claude Managed Agents environment**

When planning who will look after an agent built on Claude Managed Agents (beta), count the jobs that come with its sandbox. A sandbox is an isolated workspace, such as a container, in which the agent executes commands and handles files. Who runs it depends on the environment type.

*Cloud environment: nothing to operate.* Every session receives a fresh Linux container of its own on Anthropic-managed infrastructure. Common languages, databases and utilities are installed before the session starts. Anthropic handles the container's lifecycle, mounts files and GitHub repositories, and mounts memory stores at `/mnt/memory/`. Two choices remain yours: the network rules that you set on the environment and any additional packages that you want installed.

*Self-hosted sandbox: a standing list of duties.* Here you run a worker, a program that carries out the agent's bash and file tool calls on your machines. Your plan needs an owner for each of these:

- the hosts that run the worker, and their hardening
- limits on those hosts' network access, since your own network policy decides what the sandbox can reach
- the environment key that authenticates the worker (on Claude Platform on AWS and Claude Models on Google Cloud (Anthropic managed), the worker uses the platform's credentials instead)
- the sandbox lifecycle
- mounting of files and GitHub repositories

That second list is justified only when tools must run on infrastructure under your control. A team that is new to Managed Agents, or unsure of its needs, should begin with the default cloud environment, as the "Get started with Claude Managed Agents" quickstart does.